**How Claude Code talks to a local Python MCP server**

When Claude Code uses a local MCP server of the stdio kind, it starts that server as a program on the machine it is running on. Messages travel to the server through standard input, and answers come back through standard output, the two channels that give stdio its name. Other apps can play the same role as Claude Code. A server built with the MCP Python SDK, held in a variable `mcp`, communicates this way when it is started with `mcp.run()`:

```python
if __name__ == "__main__":
    mcp.run()
```